**Comparing cost across context-window pricing tiers**

Claude API cost analytics distinguishes two context-window pricing tiers, labeled `0-200k` and `200k-1M`. Seeing them side by side takes `group_by[]=context_window`, which reports the cost of each tier separately. Keeping just one tier in the report takes a filter holding that tier's label. That filter is `context_windows[]` on Get Cost By Dimension, the beta endpoint at `GET /v1/organizations/analytics/cost`.